**Tested on the Claude API, shipping elsewhere**

*This Python SDK call runs fine. Can I treat that as proof the same model and budget are supported on my production cloud?*

```python
response = client.messages.create(
    model="claude-opus-4-5-20251101",
    max_tokens=16000,
    thinking={"type": "enabled", "budget_tokens": 10000},
    messages=[{"role": "user", "content": prompt}],
)
```

No. That call uses extended thinking, a legacy feature, and its support depends on the model and the platform together. Claude Opus 4.5 is available for it on the Claude API, yet Amazon Bedrock (not bedrock-runtime) and Microsoft Foundry hosted on Azure list only Claude Haiku 4.5. Amazon Bedrock (bedrock-runtime), Claude Platform on AWS, Google Cloud and Foundry hosted on Anthropic do list Opus 4.5 as available. Claude Mythos Preview is the extreme case, listed on the Claude API alone. Check your exact model and platform pair before deploying.